**Claude Security plugin: supported versions**

The Claude Security plugin for Claude Code receives security fixes on its latest released version. Its security policy states that there are no long-lived support branches, and it tells users to update to the newest version before reporting a vulnerability in the plugin. The version number to include in a report is found in `.claude-plugin/plugin.json`.